The head of engineering at a telescope manufacturer asks which repositories and connectors Claude has in the firmware channel on Slack. A developer reads the channel's settings, finds the model and instructions, and sees nothing about access.

In Claude Tag, such access is grouped into Bundles, named sets of things like connectors and repositories. The Claude Tag API (beta, Claude Enterprise organizations only) offers no endpoint that returns the Bundles of a particular channel or workspace, so the developer approaches it from the other end:

1. Call List Bundles.
2. List each Bundle's targets, meaning its attachments to channels and workspaces.
3. Keep the Bundles with a target whose `slch_` ID is the firmware channel, or whose `slws_` ID is its workspace.

The result has gaps. Bundles that Claude Tag manages aren't listed, and attachments to anything else, such as the Slack defaults, must be checked in claude.ai.